**Q: My app already consumes the session event stream in Claude Managed Agents. Once the agent kicks off a big background job with lots of agents, which events relate to it?**

Look for events named `workflow_run.*`. That big background job is a workflow run, part of the dynamic workflows feature, in which an agent runs many agents in phases. Workflow runs have an event family of their own, and its names begin with `workflow_run.`.

For context, a session streams events back to your application, and the primary way to receive agent output in real time is:

```
GET /v1/sessions/{id}/events/stream
```

The feature behind these events is enabled on the agent with `multiagent: {type: "multiagent_20261001", workflows: {type: "enabled"}}`. The `workflow_run.` prefix tells these events apart from others such as `agent.tool_use`.